**Q: On long background runs, Claude Code sometimes writes me a nice progress summary and stops, with half the items still open. How do I get it to carry on?**

Set a goal with the `/goal` command:

```text
/goal all tests in tests/auth pass and lint is clean
```

The text after `/goal` is a condition. A separate model checks it against the conversation after every turn, and Claude keeps going until the condition is met. If Claude ends a turn with a summary while work remains open, the goal sends it back.

Long background runs like yours are where `/goal` matters. You rarely need it when you're in the session yourself.